**Q: A teammate told me the Anthropic PHP SDK only takes closures as middleware. I have an object I'd rather reuse. Do I have to wrap it in a function?**

No. Middleware is code that runs around each HTTP request the client sends, and the `middleware` request option accepts two forms. One is any callable that takes the request and `$next`. The other is an instance of a class that implements `Anthropic\Middleware`, with a `handle()` method that has the same signature. Make your class implement that interface and pass the object directly.

For comparison, here is the callable form:

```php
use Psr\Http\Message\RequestInterface;
use Psr\Http\Message\ResponseInterface;

$passThrough = function (RequestInterface $request, \Closure $next): ResponseInterface {
    return $next($request);
};

$client = new Client(requestOptions: ['middleware' => [$passThrough]]);
```